**MCP roots are guidance, not access control**

Roots in the Model Context Protocol (MCP) are the filesystem directories and files that a client exposes to a server as relevant. They serve as informational guidance and do not act as an access-control mechanism. MCP itself does not enforce that a server stays within the roots it has been given, so listing a directory as a root does not confine the server to it at the protocol level. The Roots feature is deprecated as of protocol version `2026-07-28`.